**Which identifier for computer use on `claude-sonnet-5-6`?**

*Short answer is fine.*

Use the `computer_toolset_20260801` toolset. Computer use on Claude Sonnet 5.6 requires it.

The tool to move away from is `computer_20251124`. Claude Sonnet 5.5 accepts it on Amazon Bedrock, but Claude Sonnet 5.6 returns a 400 error for it. Swapping the name is only part of the work: you also update your agent loop, the code that carries out the model's actions and returns the results.

Since the move changes your tools, apply it in new conversations. Claude Sonnet 5.6 returns a "bound to a different conversation" 400 error by default when the tools before a returned thinking block have changed.